`IMeetingRecordingController::StartRawRecording()` is the first SDK call made when share capture begins in the Windows Meeting SDK example of the partner-built Zoom plugin (Anthropic's knowledge-work-plugins repository). According to that example, raw recording is required for raw data access, so the call has to come first. When the result is anything other than `SDKERR_SUCCESS`, the code prints the error and goes no further.

```cpp
// Start raw recording first (required for raw data access)
SDKError err = g_recordController->StartRawRecording();
if (err != SDKERR_SUCCESS) {
    std::cerr << "Failed to start raw recording: " << err << std::endl;
    return;
}
```